A tabletop-campaign planner keeps one Claude API conversation open for an entire evening. To hold it to a manageable size, its developer wrote client code that drops the oldest message on every turn, and that per-turn trimming restarts the prompt cache every turn.

Context editing is the platform feature that fits a long conversation like this. It clears older content on the server, and it restarts the cache only when it clears. Each clear still restarts the prompt cache at that point, so small, frequent clears are a poor bargain. The developer should clear enough at once to make each restart worth it.

Cleared content is material the model could previously read, so recall needs checking on an eval, for example by asking about a character introduced early in the session. Combining context editing with a message thread has separate considerations to review first.